# How to prepare for a design-space-explore run

The design-space-explore skill in Claude for Manufacturing builds CAD variants of an existing model in Autodesk Fusion. An engineer can get ready in four steps.

1. **Open the base model in the Fusion desktop app.** The base model reaches the skill as a live CAD connection. That connection is desktop only and acts on the open document through command-based operations on live geometry. No server-side fetch path exists, so a document that is not open on the user's machine leaves nothing to act on.

2. **Consider whether the model is parametric.** A parametric model is built from driving dimensions: change `wall_thickness` and the geometry regenerates. The skill warns that many real production models are not properly parametric and that automated variant generation will not work on them. It calls this its single biggest practical risk.

3. **Gather the remaining inputs.** The parameters to vary, with their ranges, come from the engineer in conversation. Constraints come from the engineer and from the trade study definition. Trade study targets and criteria come from the definition belonging to the `trade-study-report` skill or from a document in M365. Prior variants and results are documents in M365.

4. **Be ready to approve a plan.** The skill tells Claude to present the parameters, ranges, step or sampling strategy and the resulting variant count, stated plainly, and to get an explicit yes before generating anything. Counts climb quickly: five parameters at five values each make 3,125 combinations. The skill names generating 200 variants nobody asked for as the obvious failure.